**"Couldn't read your organization's managed settings" in Claude Code**

The wording `Claude Code couldn't read your organization's managed settings to check which models they allow` is one form of the "Can't switch to the default model" error. Managed settings are the Claude Code settings an organization's administrator controls. When they can't be read as you pick the Default model, Claude Code refuses the switch rather than apply it unchecked, and the session keeps its current model. Restart Claude Code first. If the message keeps appearing, ask your administrator to check the managed settings.